The `tools` field of an `agent_with_overrides` object, used to adjust one Claude Managed Agents session (beta), can be cleared with `null` or an empty array, subject to one skills-related condition. If the session's effective `skills`, meaning the value it would actually run with, is non-empty, the request returns a 400 error. Skills require the `read` tool, and clearing `tools` would remove it.